To decide where a film-subtitling service should run, its tech lead sketches a scoring grid: hosting options down the side, with columns for maturity and for which Claude models each one offers to a saved, reusable assistant. She expects one option to be ahead of the rest.

Those two columns come out identical. The Managed Agents API, through which Claude Managed Agents stores versioned agent configurations and runs sessions against them, has the same entry on every platform that supports it:

| Platform | Status | Models |
| --- | --- | --- |
| Claude API | Beta | All models |
| Amazon Bedrock | Beta | All models |
| Claude Platform on AWS | Beta | All models |
| Claude Models on Google Cloud (Anthropic managed) | Beta | All models |

No platform is past beta, and none has narrower model coverage, so neither column can break the tie. One real difference deserves a row of its own: on Amazon Bedrock, some agent configuration behavior works differently.